Every Monday, Rosa types nearly the same five requests to Claude in her nonprofit's grant applications channel. When she's away, nobody asks and nothing moves. She would rather explain the goal once and have Claude carry it forward.

Claude Tag supports this through a standing responsibility, which is an ongoing job handed to Claude in a channel. It goes further than replying to one message at a time. Claude doesn't wait for someone to ask: it works toward a larger goal on its own, decides what needs doing, and acts on it over days or weeks.

Such a job can take the form of coordinating work across many threads, owning an outcome, or providing continuity while people rotate. To start, Rosa documents her standard process and gives it to Claude in the channel with automatic replies on. Claude saves the job to the channel's notes.